# Briefing: Step 3 of the clinical-trial-protocol skill

Anthropic's anthropics/healthcare GitHub repository contains clinical-trial-protocol, a Claude Code skill that drafts clinical study protocols for medical devices or drugs in separate steps. Each step saves its work in waypoint files, which sit in a `waypoints/` folder. Step 3, titled "Clinical Protocol Intervention Details", is the subskill that generates the intervention-specific Sections 6-7.

**Scope.** Step 3 adds six topics to the protocol foundation: intervention administration, dose modifications (if applicable), preparation and handling, randomization and blinding, compliance monitoring, and discontinuation procedures.

**Inputs.** Four waypoint files are required:

- `waypoints/intervention_metadata.json`, which must contain the `protocol_template` field from Step 2
- `waypoints/01_clinical_research_summary.json`
- `waypoints/02_protocol_foundation.md`, holding Sections 1-5 from Step 2
- `waypoints/02_protocol_metadata.json`, which must show `step_2_status: "completed"`

**Work performed.** The subskill confirms that Step 2 is finished, reads the protocol template and the shared guidance, and synthesizes the content of Sections 6-7. It writes those sections to a new file, `waypoints/03_protocol_intervention.md`, and then updates the protocol metadata tracking file.

**Length.** The target for Section 6, Study Intervention, is about 1,000 lines, and the section varies with the complexity of the intervention. Subsection 6.1, Study Intervention(s) Administration, has a target of 300 lines and comes in two versions, one for devices and one for drugs and biologics.

**Status of the output.** The skill's README states that generated protocols are preliminary and do not constitute official FDA or IRB determination or approval.